**I'm new to this and hosting my Zoom meeting demo on GitHub Pages. I assume I can just add the COOP and COEP headers somewhere in the repo to get SharedArrayBuffer?**

You can't, because GitHub Pages doesn't support custom headers. COOP and COEP (`Cross-Origin-Opener-Policy` and `Cross-Origin-Embedder-Policy`) are the usual way to get the cross-origin isolation that SharedArrayBuffer requires, but for GitHub Pages the Zoom plugin's guide, in the anthropics/knowledge-work-plugins repository, uses the Service Worker method instead. There are three steps:

1. Download `coi-serviceworker.js` from gzuidhof/coi-serviceworker on GitHub.
2. Place it in the repository root.
3. Add it to your HTML before other scripts:

```html
<script src="coi-serviceworker.js"></script>
```

The guide notes that this method adds slight overhead and requires service worker support.